**Q: We're planning a live working session where three of us edit the same Claude Design project at once. That's fully supported, since shared designs can be edited?**

Only partly. People you share a design with can view, comment on, or edit it, but simultaneous editing is a different matter. In Claude Design, having two or more people edit one design project at the same time is still basic, and it may not work reliably. That is a known limitation, and it applies from the second concurrent editor onward, so three people are affected. For your session, a safer plan is to have one person make the edits at any given moment.